When a project can be summed up as "Use X to do Y in Z," it may have too many fixed parameters, which means more than two choices locked in. Other signs are a forced match between technique and application, a plan where one failed assumption brings everything down, and a stronger attachment to how than to what. These checks belong to the "Goldilocks Test," Phase 3 of the Parameter Fixation Strategy in the scientific-problem-selection skill of Anthropic's Bio-Research plugin.